# Troubleshooting load and type-check problems in anthropic-sdk-ruby

**A new file isn't loaded.** The Anthropic SDK for Ruby does not autoload. Its entry point, `lib/anthropic.rb`, is one explicit `require_relative` list, and each new file has to be added there in dependency order.

**`steep check` fails after a standard library is introduced.** A newly used stdlib is recorded in `manifest.yaml`, and the Steepfile loads each entry of that file as an RBS library. When the library has no RBS signatures, add it to the Steepfile's exclusion list as well.

**A code-generation sync conflicts in `lib/anthropic.rb`.** The repository's CLAUDE.md prescribes the resolution. Keep all hand-written `require_relative` lines, take the generated side unchanged, including what it removes, and then confirm that the gem loads:

```
bundle exec ruby -e 'require "./lib/anthropic"'
```

**Sorbet flags `message.stop_reason == :tool_use` as always false.** In Sorbet-checked files such as the typed examples, this comparison is an error. Since Sorbet lacks literal types, the SDK's API enums are branded `Symbol` aliases with constants, among them `Anthropic::StopReason::TOOL_USE` and `Anthropic::Models::AnthropicBeta::*`. Compare with the constant:

```ruby
message.stop_reason == Anthropic::StopReason::TOOL_USE
```

**Sorbet rejects a `case … in` branch.** Pattern matching of that kind never narrows a type in Sorbet, and under `typed: strong` it is refused as an untyped branch. Rewrite it with `case … when Klass`, with `is_a?`, or with a class filter such as `content.grep(Anthropic::Models::ToolUseBlock)`.